The `/ip-legal:cease-desist` skill, which belongs to the ip-legal plugin in Anthropic's claude-for-legal repository, has a receive mode (`--receive`) that triages a cease-and-desist letter someone sent to the user. One option in its triage memo is to negotiate. When negotiating is the outcome, based on the memo's recommendation and the user's confirmation, the skill tells Claude to start a holding letter or negotiation track in the matter.